Every time a request is turned away for a limit, Priya's desktop coding app waits a minute and tries again. For one user signed in with a claude.ai subscription, the loop never ends. The app is built on the TypeScript Agent SDK.

Priya needs to inspect `errorCode` on `SDKRateLimitEvent`, the message (`type: "rate_limit_event"`) emitted when the session encounters a rate limit. When `rate_limit_info.errorCode` is `"credits_required"`, the rejection comes from a claude.ai subscription whose included usage is exhausted. The session cannot continue until the user buys usage credits, so the app should tell the user that instead of looping. The field requires Claude Code v2.1.181 or later.

```typescript
import { query } from "@anthropic-ai/claude-agent-sdk";

for await (const message of query({ prompt: "Fix the failing test" })) {
  if (
    message.type === "rate_limit_event" &&
    message.rate_limit_info.errorCode === "credits_required"
  ) {
    console.log("Included usage is exhausted. Buy usage credits to continue.");
  }
}
```